**Tying a Claude Code session's usage to a claude.ai Project**

*Question:* We're on Enterprise and want a session's usage reported under a specific claude.ai Project. How do I set that from Claude Code?

*Answer:* Use `/project`, which sets the claude.ai Project for the current session's usage reports. Its syntax is:

```
/project [id|address|clear] [--save]
```

Three conditions have to hold. You need Claude Code v2.1.345 or later. Feature-flag fetching is required as well. Finally, the command is available on Enterprise plans, but whether you get it depends on your organization's data and compliance setup, so an Enterprise plan alone doesn't guarantee it.